A financial analysis agent on `claude-opus-5-6` can combine Anthropic's pre-built Excel skill with a custom skill already uploaded to the workspace. In Claude Managed Agents (beta), both are attached at agent creation as entries in one list. With the Anthropic Python SDK, that list is passed as `skills` to `client.beta.agents.create`, next to `name`, `model`, and `system`.

```python
import anthropic

client = anthropic.Anthropic()

agent = client.beta.agents.create(
    name="Financial Analyst",
    model="claude-opus-5-6",
    system="You are a financial analysis agent.",
    skills=[
        {"type": "anthropic", "skill_id": "xlsx"},
        {"type": "custom", "skill_id": "skill_01AbCdEfGhIjKlMnOpQrStUv", "version": "latest"},
    ],
)
```